# Timeline of an AWS Amplify Deployment: Claude Customer Support Agent Quickstart

A deployment of the Claude Customer Support Agent quickstart (from the anthropics/claude-quickstarts repository) on AWS Amplify passes through console setup, the build defined in a YAML file, and a conditional permissions step.

**First: setup in the AWS Console.** The developer selects Amplify, clicks "Create new app", picks GitHub or another preferred provider, and chooses the repository. Editing the YAML file, which is marked `version: 1`, comes next. The developer then chooses between creating a new service role and using an existing one, and adds environment variables under "Advanced settings".

**Second: launch.** Clicking "Save and deploy" starts the deployment process.

**Third: the preBuild phase.** The YAML file specifies one command here:

```
npm ci --cache .npm --prefer-offline
```

**Fourth: the build phase.** `npm run build`, the Next.js build, runs before anything else in this phase. Afterward, `echo` commands write four variables into `.env` in this order: `ANTHROPIC_API_KEY`, `KNOWLEDGE_BASE_ID`, `BAWS_ACCESS_KEY_ID` and `BAWS_SECRET_ACCESS_KEY`.

Below the phases, the same file declares the artifacts and the cached paths:

```yaml
artifacts:
  baseDirectory: .next
  files:
    - "**/*"
cache:
  paths:
    - .next/cache/**/*
    - .npm/**/*
```

**Last: after deployment, if a new service role was created.** The developer opens the deployments page, selects the new deployment, clicks "App settings" and copies the Service role ARN. In the IAM (Identity and Access Management) console, the developer finds that role and attaches the "AmazonBedrockFullAccess" policy. This step gives the Amplify app the permissions needed to interact with Amazon Bedrock, which the quickstart uses for knowledge retrieval.